Thinking, Claude's reasoning before an answer, works with twenty model IDs on Claude Platform: `claude-fable-5-2`, `claude-fable-5-1`, `claude-fable-5`, `claude-mythos-5-2`, `claude-mythos-5-1`, `claude-mythos-5`, `claude-mythos-preview`, `claude-opus-5-6`, `claude-opus-5-5`, `claude-opus-5`, `claude-sonnet-5-6`, `claude-sonnet-5-5`, `claude-sonnet-5`, `claude-haiku-5-5`, `claude-haiku-4-5-20251001`, `claude-opus-4-8`, `claude-opus-4-7`, `claude-opus-4-6`, `claude-sonnet-4-6`, and `claude-opus-4-5-20251101`. Two of these IDs carry a date suffix, and one is labeled as a preview.